**Q: Is the early-finisher task in the math teacher plan the same one my students see on their worksheets?**

Yes. In the `k12-lesson-differentiation` skill (anthropics/k12-teacher-skills), the early-finisher task is called the anchor activity, and the math teacher plan's Anchor Activity part pulls it in with `from_shared: anchor_activity`. That is the same student-facing task printed on every worksheet, where it sits under the heading "If you finish early" for Groups A, B and C.

The teacher plan adds one thing the students don't get: a single teacher-only line saying when to deploy the activity and why it requires mathematical reasoning.